**Q: If I strip the local storage folder out of a Claude Office add-in export, it's free of credentials, yes?**

No. Local storage holds the add-in's sign-in credentials, but an export made with the `claude-for-msft-365-install` plugin's scripts also contains connector tokens in the `claude-mcp-gateways` database. That database is its own folder on macOS and sits inside the `.indexeddb.leveldb` folder on Windows, so it remains after local storage is deleted. Conversation text is in the export too.

On Windows the `Local Storage` folder is the whole profile's store, so it also holds whatever other add-ins and sites keep there, which can include their credentials. A rebuilt machine signs in again regardless.